**Q: We connected a Claude Tag Bundle to one of our Slack channels and now want it gone from there. Is there an API call for that?**

Yes. Detach Bundle is the beta organization endpoint for Claude Tag in the Claude API that does this job. It detaches a Bundle from a Slack channel, and it works the same way for a Bundle attached to a whole Slack workspace. You send a `DELETE` request to `/v1/organizations/claude_tag/bundles/{bundle_id}/targets/{target_id}`, naming the Bundle by its `capp_` identifier and the attachment by its Bundle Target identifier, which starts with `btgt_`. A successful call returns a `BetaClaudeTagDeletedBundleTarget` object confirming that the Bundle was detached.